**Q: Can one set of credentials and headers cover both ways of unlinking a Claude billing customer? I'd love a single helper function.**

No, the two routes in Linked billing (part of Claude Platform OAuth, a Beta Service that can change and might not suit production use) authenticate differently.

The Claude API's `POST /v1/user_profiles/{id}/unlink` runs as your app's operator service account, using that account's access token from Workload Identity Federation. It also needs the beta header `user-profiles-search-2026-08-30`. Without that header, the endpoint returns `404`.

The revocation request to `auth.claude.com` uses your app's client authentication, such as a client assertion, which is a JWT for your app's **Expected audience**. It takes no beta header at all. A shared helper has to branch on the route for both the credential and the header.